The Compliance API affects Enterprise Frontier Safeguards (EFS, beta) on Claude Platform on AWS at two points. At save time, having it off means Access Transparency (the record of Anthropic personnel access to covered data) can't turn on, so Anthropic refuses the save. At request time, anything sent while it's off might have no Transcript, even after you turn it on. Confirm the **Compliance API** toggle on the Claude Console's Compliance page before you send requests, and keep it on.